`ANTHROPIC_CUSTOM_HEADERS` and `ANTHROPIC_WEBHOOK_SIGNING_KEY` are environment variables whose reach widened in the Anthropic Go SDK v2. They now apply to every Claude API client built by `anthropic.NewClient`. The v1 SDK read them under a narrower condition: only when no credential was held in the environment and none was held in a profile on disk.